An organization that sees more than seat charges on its Claude Team plan bill should check one setting in particular. Charges for usage past the limits of members' seats can appear on the bill when usage credits are enabled on the plan. Usage credits are therefore one of the items, alongside seat count and seat upgrades, that can affect what a Team plan organization pays.